**Where a Claude cost search has no spending ceiling**

Until some configuration clears the quality floor, a Claude model × effort search has no passing cost to compare further cells against. If the top tier fails at low effort, the search moves along that row to higher effort with nothing to cap it. The very first run is safe from this, as it uses the top tier's least expensive setting. The open-ended stretch is an acknowledged cost of the staircase walk: it pays for learning whether the top row can pass at all, the regime probe.